Monday morning, a construction firm's site manager finds that the unattended coordination agent never asked the electrical crew for its dates. The agent runs on Claude Fable 5.2, and its system prompt lists "sending messages to people outside this conversation" among the steps that need approval.

The rule is too broad. Anthropic tested that wording on simulated tasks where nobody was present to approve, and Claude Fable 5.2 held back about half of its routine requests to colleagues and other teams.

Approval rules in a system prompt should name the particular actions to be double-checked. The firm might require approval for cancelling a crane rental or signing a change order, which leaves ordinary scheduling questions outside the rule. The rewritten prompt should apply to new conversations only, because a stored conversation resumed after `system` changes can fail with a 400 error on Claude Fable 5.2.